**The "reinstalls the Claude app" link**

Claude Tag includes a **reinstalls the Claude app** link in its reply "This workspace's Claude app installation is out of date". A Slack workspace admin fixes the error in three steps:

1. Click that link, or open Claude for Slack (claude.com/claude-for-slack) and click **Add to Slack**, without uninstalling first.
2. Approve Slack's consent screen, which lists each permission being added.
3. Run `@Claude connect` again.

A pairing code in the new reply confirms that the reinstall worked.